Customers of a supplier-vetting tool prepay $4 per check, and the developer intends to set the agent's spending limit to exactly `"400"` cents. The agent runs several threads and searches the web often.

That leaves no margin. A session budget in Claude Managed Agents (beta) is a bound on new work rather than an exact stopping point. It is compared against list cost, the session's consumption at public list rates, and is checked between model requests. Model spend past the cap is at most the cost of one model request for each thread, so more threads mean more possible overshoot.

Tokens are not the only extra. The tool calls in that last request's response still run, and their web searches ($10 USD per 1,000) and running time ($0.08 USD per hour) also count toward list cost. To keep list cost within $4, set `max_list_cost` lower with that margin in mind.